**Q: How do I get archived environments when listing through Terraform?**

Use `include_archived`. It is an optional Boolean argument of the `anthropic_beta_environments` data source in the Anthropic Terraform provider (public beta), and it includes archived environments in the response.

```hcl
data "anthropic_beta_environments" "with_archived" {
  include_archived = true
}
```

The results arrive in the read-only `items` list. To tell archived entries from the rest, look at each entry's `archived_at` attribute: it holds the RFC 3339 timestamp of when the environment was archived, and it is null if the environment is not archived.